AWS's Web Search Tool is among the MCP tools available to agents in Claude Managed Agents on Amazon Bedrock (beta). Like other MCP tools there, it reaches an agent through Amazon Bedrock AgentCore Gateway. Access to gateway tools depends on two controls: the IAM role the session runs as, and the authorization belonging to the gateway itself. AWS describes the Web Search Tool on its Add tools and skills page.